**A failed hook blocks a tool call on Windows in Claude Code**

On a Windows machine where Claude Code is unable to locate Git Bash, a hook failure or a hook timeout can stop the tool call that the hook was handling. You can recognize this situation from the wording of the hook error shown in the transcript. The message contains the phrase `blocking because Git Bash wasn't found`, which names the missing Git Bash as the reason for the block.